The Models API on Claude Platform exposes `capabilities.thinking.types`, which reports the thinking types a given Claude model supports, so code can look before it builds the `thinking` field of a Messages API request. Each key in it should be read by itself. Support is also no guarantee of success, as a supported value can be rejected for some other reason. Effort level is one: Claude Opus 5 accepts the type `"disabled"` at `low`, `medium` and `high` effort but returns a 400 error at `xhigh` or `max`.